A startup's finance lead questions why the engineering team would choose a pricier AI model when cheaper ones exist, and asks for an example of a company that made that trade. Reversia, which translates Shopify stores with Claude, made it openly. Co-founder Anatole Rozan said of Claude: "It's overall more expensive than some alternatives, but we haven't found anything better to this day." His reasoning rests on what Reversia sells. "For a product where translation quality is the entire value proposition, that's what matters," Rozan said. The choice followed Reversia's side-by-side benchmark of multiple providers' models on real merchant content, in which Claude scored highest on all four quality metrics. The judgment is Rozan's own and is tied to a product whose value is translation quality.